User-level OAuth with Zoom needs an authorization code callback, and Zoom Marketplace's OAuth redirect/allow list is the place to look up that value. The Zoom plugin for Claude, a partner-built plugin in the `anthropics/knowledge-work-plugins` GitHub repository, says so in its OAuth environment variables reference. There, the callback is stored under the `.env` key `ZOOM_REDIRECT_URI`, whose "Required" column reads "User-level OAuth".